Too much work piles up mid-board on one engineering manager's team, and she wonders how a tool should flag it and how cards could be handed between people by dragging. Scenario 3 of the Canopy `BUILD_PLAN.md` describes both checks. Canopy is a JIRA-like app specified in the archived anthropics/riv2025-long-horizon-coding-agent-demo repository.

For overload, the tester sets a WIP (work in progress) limit of 2 on the In Progress column, adds a third issue there, and verifies that a WIP limit warning appears.

For handoffs, the tester enables swimlanes by Assignee, which groups the board's issues by the person they are assigned to. Dragging an issue into a different swimlane must assign it to that user. The scenario ends by disabling swimlanes and confirming that the board returns to a flat view.